**Should I mark a run as finished on `workflow_run.error`?**

*My handler closes the run as failed when this shows up. A reviewer flagged it.*

The reviewer has a point: log the event, but don't treat it as the end. In Claude Managed Agents (beta), `workflow_run.error` reports an error of a workflow run (an execution of an agent-written program) or a start that the server refused. Its `error` has a `type` and a `message` that is safe to log.

Check `workflow_run_id` next. If it's `null`, no run started. Otherwise keep tracking the run until `workflow_run.status_ended`. A run that ends in `error` gets `workflow_run.error` first, with the same error, so you'll see that error again in the final `result`.